At a logistics firm, an operations manager notices that a dozen employees each use Claude on their own accounts. He would rather have them in one place, with room to use it more and a single view of who has access and what the company pays.

The Claude Team plan addresses that. It lets a team create a workspace that gives members increased usage and comes with tools for managing users and billing. When Anthropic launched the plan on May 1, 2024, it described it as "the best way for teams across industries to leverage our next-generation Claude 3 model family." That is Anthropic's own characterization at launch. For the manager, the practical step is to sign up for the Team plan and bring the dozen employees into its workspace.